The Anytime Testing Machine, built by the education nonprofit Pratham, uses Claude to give students feedback on practice exams. According to the Claude customer case study on Pratham, a student does not simply see a wrong answer with no context. Claude's feedback supplies a concrete explanation of the concept that the student missed, together with a clear direction for what to study next.